# Connecting outside services and content: Claude Tag, MCP servers and shared artifacts

Several September 2026 Claude Code release notes concerned the points where Claude meets systems and pages from outside.

Consider an admin setting up a connection for Claude Tag, Anthropic's Claude in Slack product. They open a preset connection form in the admin settings and realize the preset does not suit them. The 2.1.267 release (September 9, 2026) added a link labeled "Use a custom connector" to those forms, which moves the admin to a custom connection with no need to begin again.

A developer in VS Code has a parallel task with MCP servers, the Model Context Protocol servers that give Claude Code access to external tools. Version 2.1.261 (September 4, 2026) of the extension added an Add server form and a Remove action to the MCP servers dialog, keeping the work inside the IDE. That update also brought the "Build a custom style" walkthrough to the Output styles menu, which writes a custom output style file and lists it immediately.

When a remote MCP server requires sign-in, the timing of registration matters. Claude Code 2.1.265 (September 8, 2026) postponed it: no OAuth client is registered with the server until the user really authenticates.

Content from other people received its own treatment in 2.1.265. The Artifact tool, on reading an artifact written by another person, began producing a summary that regards the page as untrusted. If the page contained instructions, the summary flagged them and did not pass them along.